How much of each reply's cost goes to reasoning? The product owner of a garden-planning assistant wanted that share on a dashboard, and the developer had been guessing it from how long replies took to start.

The Claude API reports it directly. With thinking, Claude's reasoning before an answer, the response carries `usage.output_tokens_details.thinking_tokens`, the part of `usage.output_tokens` spent on thinking:

```json
{
  "usage": {
    "input_tokens": 64,
    "output_tokens": 505,
    "output_tokens_details": {
      "thinking_tokens": 163
    }
  }
}
```

Here 163 of the 505 billed output tokens were thinking. The figure is a portion of the total and shouldn't be added on top of it.

Because the assistant streams its planting advice, timing matters: `output_tokens_details` comes only in the final `message_delta` event. The dashboard logger has to read it there, since earlier events don't carry it.